**Deletion list for a removed Claude Tag channel**

A channel removal, offered in the beta Claude Tag API for Claude Enterprise organizations only, deletes these items for a Slack channel:

- Stored settings and Bundle attachments. The Bundles and their contents are kept.
- Configuration that the API doesn't show, such as the channel's own lists of plugins, skills, and channel managers.
- Sessions and their transcripts, running sessions included.
- Memory, meaning what Claude keeps about the channel between sessions.
- Routines (scheduled tasks) and artifacts published from the channel.

Some related data, such as some restarted or expired sessions, can remain.